**Q: What's a minimal curl call for listing spend limit increase requests in the Claude API, and is the version header mandatory?**

The `anthropic-version` header is an optional string on the beta List Spend Limit Increase Requests endpoint. The documented example call does include it, with the value `2026-10-21`:

```bash
curl https://api.anthropic.com/v1/organizations/spend_limit_increase_requests \
    -H 'anthropic-version: 2026-10-21' \
    -H "Authorization: Bearer $ANTHROPIC_API_KEY"
```

This example authenticates with an `Authorization: Bearer` header that holds the key from the `ANTHROPIC_API_KEY` environment variable. It sends no query parameters, so the default `limit` of 20 applies and requests of all statuses are returned, most recent first.